**Reading an eligibility record, entry by entry**

A platform built on Claude Platform keeps notes as it decides which of its customers ("end customers") may receive zero data retention (ZDR). This platform has eligibility criteria that Anthropic approved in writing, so it begins by applying them to every end customer. The layout below is the team's own; what it must capture for the criteria check is the criteria, the date and the result.

| End customer | Direct agreement | Criteria | Date | Result |
|---|---|---|---|---|
| Harbor Freightways | Yes | Approved criteria | March 4 | Met |
| Tamsin Labs | Yes | Approved criteria | March 4 | Not met |
| Orrery Media | No | Approved criteria | March 5 | Met |

Harbor Freightways has both ingredients, an agreement and a pass, so it is eligible. When the team marks it, the type is `policy`.

Tamsin Labs isn't settled yet. An end customer that misses the approved criteria is also checked against Anthropic's eligibility list, and appearing there makes it eligible because it has a direct agreement.

Orrery Media is out. Both routes, criteria and list, require a direct agreement with the platform, so the team must not start serving it with ZDR.

The record covers only the first stage of the work. Next the team separates eligible traffic from other traffic, and after creating user profiles it marks the eligible end customers.

Two other platforms would have different notes. One without approved criteria gets the list, which it can match on its own systems. One that Anthropic told its end customers apply directly follows "Let end customers apply for zero data retention".